**Q: Our LLM gateway needs a tenant header on every call. Is there any way to get Claude Code to send one?**

Set `ANTHROPIC_CUSTOM_HEADERS`. This variable makes Claude Code add extra HTTP headers to every API request, and it's meant for gateways that require a tenant header or a routing header on each request.

It is one of the conditional variables in a gateway rollout, so leave it out when your gateway has no such requirement. When you do need it, distribute it along with the gateway address and the credential, either centrally through managed settings or as a value that developers set themselves.